Volunteers at an animal shelter want to review what an agent types into adoption profiles, and their coordinator may want clicks reviewed later as well. The Python developer wants that to be a one-line switch.

The beta computer toolset in the Claude Python SDK passes calls to a `confirm` approval callable, which can consult a named set. Here `ask_user()` is the developer's own prompt function.

```python
from anthropic.tools.computer import BetaComputerConfirmContext

KEYBOARD = {"type", "key", "hold_key"}
CLICKS = {
    "left_click", "right_click", "middle_click", "double_click",
    "triple_click", "left_click_drag", "left_mouse_down", "left_mouse_up",
}
ASK_FIRST = KEYBOARD

def confirm(context: BetaComputerConfirmContext) -> bool:
    if context.member not in ASK_FIRST:
        return True
    return ask_user(f'Allow "{context.member}"?\n{context.input.to_dict()}')
```

`context.member` is the tool's name. To include clicks, she sets `ASK_FIRST = KEYBOARD | CLICKS` (in the TypeScript SDK, `new Set([...KEYBOARD, ...CLICKS])`). One caution applies either way: every tool missing from `ASK_FIRST` is approved automatically, including any tool added later.